**Subject line, attachments and where the draft goes**

An executive assistant who prepares correspondence for two investment partners has three practical questions about a first email to a founder. What goes in the subject line? Should the firm's brochure be attached? Where will the draft appear?

The email draft guidelines of the `deal-sourcing` skill, in the private-equity plugin of Anthropic's anthropics/financial-services repository, answer each one:

- The subject line is short and specific. It references the company or sector rather than "Investment Opportunity".
- There are no attachments on first touch, so the brochure stays out of the opening email.
- The email includes a clear but low-pressure call to action (CTA), the request that the founder can respond to.
- Claude drafts in Gmail if it is available. Otherwise it outputs the email as text for the user to copy.

The skill's own soft ask is "Would you be open to a brief conversation?"